**Q: My parser crashed reading `user.id` on a session that someone kicked off by mentioning Claude in Slack. Who owns that session?**

An agent does. In the Compliance API remote session list (`GET /v1/compliance/apps/sessions/remote`, Claude Enterprise only), a Claude Tag session started by a Slack mention is an example of an agent-owned session. On such sessions `user` is `null`, and `agent_id` holds the agent's ID, which starts with `cagt_`.

To find the human behind it, check `started_by_user`. That field identifies the person who started the session only when one is recorded, so it can also be `null` on a Claude Tag session. Guard both `user` and `started_by_user` against `null` before reading from them.